Kenji maintains a shared HTTP client for his engineering consultancy, and every outgoing call must declare which headers it sends and which are mandatory. He is adding a call that lists the access groups of the firm's Claude Enterprise tenant and wonders how to record the version header.

For the Claude API's List RBAC Groups endpoint, `GET /v1/organizations/rbac_groups`, the `anthropic-version` header is a string and it is optional. Kenji can therefore mark it as not required in his client. The endpoint is one of the beta organization endpoints, and only Claude Enterprise organizations can use it. A request that includes the header, with the value `2026-10-21`, looks like this:

```bash
curl https://api.anthropic.com/v1/organizations/rbac_groups \
    -H 'anthropic-version: 2026-10-21' \
    -H "Authorization: Bearer $ANTHROPIC_API_KEY"
```